Changing a git setting that a Claude Code self-hosted runner imposes on lifecycle hooks can be done from the runner's environment, on v2.1.280 or later. You export the key and its value under matching numbers, beginning with `0`, plus a total. The total must be right: if it promises a final pair that's missing, all of your overrides are dropped, and a `[runner:warn]` line appears at startup. In self-hosted environments (public beta, Team and Enterprise plans), a single override uses `GIT_CONFIG_KEY_0`, `GIT_CONFIG_VALUE_0` and `GIT_CONFIG_COUNT`:

```bash
export GIT_CONFIG_KEY_0=core.hooksPath
export GIT_CONFIG_VALUE_0='<hooks-dir>'
export GIT_CONFIG_COUNT=1
```